A platform engineer at a logistics firm sees a Claude Tag setting in effect in one Slack workspace and cannot tell who set it. Was it stored on the workspace, or did it come from somewhere broader?

In the Anthropic Terraform provider (public beta), the `anthropic_beta_claude_tag_slack_workspaces` data source answers this with the read-only `sources` attribute on each item. For every setting, `sources` names the settings level that its value in `settings` comes from. Its members are `enabled`, `environment_id`, `guest_policy`, `instructions`, `model` and `reply_mode`, the same six names that `settings` has.

Setting `include_inherited` to `true` makes `settings` hold what applies once the organization's Slack defaults are taken into account, and every member of `sources` then names a value's level.

```hcl
data "anthropic_beta_claude_tag_slack_workspaces" "all" {
  include_inherited = true
}

output "where_settings_come_from" {
  value = [for w in data.anthropic_beta_claude_tag_slack_workspaces.all.items : w.sources]
}
```